**Q: Beyond initial setup, what can Vapi's Composer do in a chat?**

Composer, the Claude-powered assistant on Vapi's voice agent platform, has a catalog of 100+ tools that reaches past agent setup. Within a chat thread, it can search the web to fill in details missing from a prompt or provision a new phone number. It can also run a simulation against a proposed change and analyze a transcript. For a view across many agents, Composer can compute fleet-wide metrics such as p95 latency, which is the 95th-percentile latency.